For a long time, a property manager named Gus kept a sticky note listing every computer where he had signed in to Claude, because previously there was no way to see which sessions were active on an account.

Session management in Claude replaces the note. Under Settings > Account, the Active sessions section ("Where you're logged in" in the updated Settings layout) lets Gus do three things. He can see all the devices and locations where his account is logged in. He can spot unfamiliar sessions that might point to unauthorized access. And he can revoke access by terminating a suspicious session with the three-dot menu (⋮) and "Log out." Termination logs the device out of the Claude account, though not out of Claude Code.